"We installed it on Friday, so why was there no report waiting on Monday?" The general manager of a small fabrication plant assumed that installing Claude for Manufacturing would set the morning numbers running each night.

The plugin's scheduling document is direct on this point: a plugin cannot schedule itself. Claude for Manufacturing, published in Anthropic's claude-plugins-official repository, ships skills, which are markdown files that shape how Claude works. It does not ship a running process, and the document says nothing inside the repository can wake up at 4am.

The document also gives the reason for saying so plainly. Pretending otherwise, it warns, is how a plant ends up believing a report is being produced when nothing is producing it. The manager's missing piece is a trigger on the plant's side, meaning something that starts a Claude session on a cadence.